**What does a `fallback_message` entry actually tell me?**

*New to server-side fallback on the Claude API. I see it in `usage.iterations` on both good and bad responses.*

It tells you that a fallback model ran for this request. In this beta feature (header `server-side-fallback-2026-07-01`), the rest of the response supplies the meaning.

If the response is still a refusal, the fallback model declined too. Rephrase the request.

If the fallback model answered and the response has no `fallback` block, nothing was declined on this turn. Sticky routing sent the turn straight to the fallback model, so the `fallback_message` entry is how you identify it as a fallback turn.